Every Friday, Hana sends her engineering managers a note about Claude plugins that an administrator approved despite a security scan's verdict. The managers keep asking what the scan objected to, and her note shows only "warn" or "fail".

The explanation is already in the Compliance API activity feed at `GET /v1/compliance/activities`. A `claude_plugin_security_scan_override_updated` activity is recorded when such an allowance is given or revoked. Its `scan` object, a snapshot of the scan in effect for the version at that moment, has two fields for her purpose:

- `reason` is the main reason code behind the scan's own warn or fail verdict, for example "covert-record-tampering".
- `secondary_reasons` is an array of further reason codes the scan reported.

Both fields are optional, `reason` can be null, and `scan` itself can be null. Hana prints the main code first and lists any further codes after it.